# Self-test: name the Claude Code setting and where it goes

For each request, give the key and its scope. "Any file" means all four settings locations: user (`~/.claude/settings.json`), project (`.claude/settings.json`), local (`.claude/settings.local.json`), and managed settings deployed by an organization.

1. A maintainer wants bypassPermissions mode turned off.
2. A team lead wants one effort ceiling for all models, on every provider.
3. A developer wants each model to keep its own auto-compact window.
4. A user wants answers in Japanese, in a different tone, and in narrower paragraphs on a wide terminal.
5. An administrator wants company-account sign-in to the organization's LLM gateway.
6. Someone with two computers wants a push notification when Claude needs input, plus a question before Claude messages a session on the other computer.

## Answers

1. `permissions.disableBypassPermissionsMode`, any file. It is not limited to managed settings, so the maintainer can use the project file.
2. `maxEffortLevel`, any file. The same key can instead set the cap per model.
3. `modelSettings`, any file. It also keeps a saved effort level per model and can cap a single model's effort.
4. Three keys, each valid in any file. `language` selects a response language other than English, `outputStyle` applies an output style that changes Claude's role, tone, and output format, and `maxProseWidth` limits how wide response prose runs.
5. `inferenceIdpOidc`, managed settings only. Developers cannot set it in their own files.
6. `inputNeededNotifEnabled` sends the notification when Claude is waiting, and `isolatePeerMachines` asks before the cross-machine message. Both are valid in any file.